**Q: My understanding is that naming a tool in `tool_choice` locks Claude to that tool only, so I can assume a single call in the response. Correct?**

Not quite. In the Claude API, `tool_choice={"type": "tool", "name": ...}` guarantees that the named tool gets called, but Claude may call other tools in the same turn.

The Claude Cookbook has a run on `claude-haiku-5-5` with `print_sentiment_scores` forced and a `calculator` tool also available. The tweet "I love my cats! I had four and just adopted 2 more! Guess how many I have now?" produced two parallel calls: the forced sentiment tool, and `calculator` with `{'num1': 4, 'num2': 2}`.

For exactly one call, add `disable_parallel_tool_use=True` inside `tool_choice`. Forcing is accepted on Claude Haiku 5.5 and rejected with a 400 error by Claude Opus 5.5, Claude Sonnet 5.5 and Claude Fable 5.1.